**Recipe: layering a polite request over a firm ceiling**

Goal: advice that is usually brief and never exceeds a known size, using the beta advisor tool (`advisor_20260301`) in the Claude Messages API. The executor model carries out the task, and the advisor model supplies plans. Code is Python.

**1. Put the ceiling on the tool.** Advisor output is the biggest driver of advisor cost, and the request's top-level `max_tokens` does not restrain it. The tool's own field covers thinking plus text, per call:

```python
tools = [
    {
        "type": "advisor_20260301",
        "name": "advisor",
        "model": "claude-opus-5-6",
        "max_tokens": 2048,
    }
]
```

**2. Compute the word request.** A prompted limit is soft and can be exceeded. For a true tolerance of 150 words, ask for about 80 percent of it, or 120.

**3. Address the advisor by name.** System prompt and user messages reach it as quoted context about the executor's task, so direct instructions work much more reliably than third-person ones. Have the framework prefix the line to the user message once and retain it, the most effective placement Anthropic tested:

```text
(Advisor: please keep your guidance under 120 words. I need a focused starting point, not a comprehensive plan.)
```

**4. Watch for cuts.** A call that reaches the ceiling returns `stop_reason: "max_tokens"` in its `advisor_tool_result` content, on both `advisor_result` and `advisor_redacted_result` and for any advisor model. The API also adds `[Advisor output truncated at max_tokens=2048.]` to the advice for the executor, and plaintext clients can read it. Both signals depend on step 1. On seeing them, raise the cap or accept partial guidance.

The request favors brevity without a mid-thought cut, while the ceiling provides the guaranteed cost or latency bound.